**Questions and Answers about Windsor.ai for Paid Media**

*Which Meta Ads formats can this Claude plugin create?*
Windsor.ai for Paid Media creates image, video and click-to-message ads, along with campaigns and ad sets. It can also duplicate an ad set and boost posts.

*Can an existing Meta ad be edited?*
Yes. The marketplace listing covers edits to targeting, bids, schedules, ad copy, images and buttons, as well as pausing and enabling.

*How do the spending controls differ between Meta Ads and Google Ads?*
Meta Ads has budgets, spend caps and editable bids. Google Ads has budgets, bidding strategies, target CPA (cost per acquisition), target ROAS (return on ad spend) and max CPC (cost per click). Locations, languages and ad schedules can be set in Google Ads too.

*How many tools does the plugin list?*
There are 19, and 13 of them begin with `get_`: `get_connector_authorization_url`, `get_connector_connect_info`, `get_connectors`, `get_current_user`, `get_custom_fields`, `get_data`, `get_destination_setup_info`, `get_destination_tasks`, `get_destinations`, `get_fields`, `get_options`, `get_subscription_url` and `get_windsor_login_url`.

*What are the other six called?*
Two begin with `create_`, namely `create_custom_field` and `create_destination_task`. The last four are `contact_windsor`, `execute_action`, `list_actions` and `upload_files`.

*Is there a separate tool name for each ad platform?*
No tool name mentions Google, Meta or any other ad platform. The listing presents the tools by name only and describes the per-platform changes separately.